# Glossary: terms used in Claude IP allowlisting

**IP allowlisting.** A beta security control for Claude Platform and Claude Enterprise organizations that accepts covered requests only when they come from IP ranges the organization trusts. An attacker who obtains a leaked API key finds it much harder to use, which can prevent data leaks and lowers the chance of paying for abusive use.

**Beta terms.** The feature is offered under the customer's agreement with Anthropic, for example the Commercial Terms of Service and the Service Specific Terms. While the beta lasts, both settings and behavior can change.

**The list.** A single set of IP ranges that applies across the entire organization. An organization admin or owner creates it in settings, and the Admin API lets your own systems change it.

**The check.** For every covered request, Anthropic looks at the public IP address the request came from, compares it with the list, and denies the request when that address is not allowed.

**Blocked page.** The screen shown to a person who connects from a disallowed address. Its title is "Your current network can't access this organization". In Claude Enterprise it appears on the web and in the desktop apps.

**Lockout.** The situation in which the people who run the organization are themselves outside the list. Holding an administrative role grants no exemption: organization admins and Claude Enterprise owners are blocked like anyone else.

**Way back in.** An optional setting that guards against lockout. An admin or owner who uses it from a disallowed address can reach the allowlist settings and nothing else in the organization.